An energy-usage analyzer has Claude write code that pulls meter readings through the company's function. A response arrives with an unfinished server block and a request for readings, and the monitoring log labels it "server tool not started".

That label is wrong for programmatic tool calling on the Claude API, where code inside the `code_execution` tool calls the app's tools. The response resembles a mixed `tool_use` response, in which a server tool is deferred until client tools finish, but nothing is deferred here. The client `tool_use` block was issued by code that is already running, and its `caller` field names the `code_execution` block that made the call.

That code is paused until the readings arrive. Sending the `tool_result` blocks, along with the `id` from the response's `container` field, resumes the execution. A more accurate log reads `caller` and reports the script as paused.